Automating Zoom account operations with machine-to-machine authentication is the subject of one use-case guide in the repository anthropics/knowledge-work-plugins on GitHub. The authentication method it uses is Server-to-Server (S2S) OAuth. It ships inside the general skill of the partner-built Zoom plugin for Claude, a plugin for planning, building and debugging Zoom integrations, and it is titled "Backend Automation with Server-to-Server OAuth".